Wei Ling has a tool name and a blob of JSON arguments from a Claude API response, and she is about to assemble the request to her lab-inventory server by hand in Rust.

The rmcp crate for the Model Context Protocol (MCP) has a type for that request. She builds `CallToolRequestParams` from the tool's name, attaches arguments with `with_arguments`, and passes the params to `call_tool` on `session`, the active MCP connection. In this code, `name` and `input` come from Claude's `tool_use` block:

```rust
let mut params = CallToolRequestParams::new(name.to_string());
if let Some(arguments) = input.as_object().cloned() {
    params = params.with_arguments(arguments);
}
let outcome = session.call_tool(params).await;
```

Arguments are added only when `input` is a JSON object; otherwise the call goes out without them. The outcome is either `Ok` with the tool's result or `Err` when the call fails. The official MCP client tutorial (version 2026-07-28) matches on both cases.